**If I forget `billing_policy` on a Claude API call, who gets charged?**

You do. Under Linked billing, a beta feature of Claude Platform OAuth, the request body's `billing_policy` field picks the payer for each request, and a body without that field is charged to your organization, the same as setting `bill_to` to `self`. The linked customer pays only when `bill_to` is `user_profile`:

```json
{
  "billing_policy": { "bill_to": "user_profile" }
}
```

This describes requests from your operator service account, the non-human account that your back end uses. There is one exception to the default: if Anthropic has limited your organization to billing customers, you can't pay for requests yourself. A request sent with a customer's own OAuth access token bills only that customer.